`created_at`, descending, is the sort key for `GET /v1/organizations/plugins/{plugin_id}/versions` in the Claude Enterprise Plugins API. The first item is consequently the version that the plugin's `latest_version_id` names. The `limit` parameter can be anything from 1 to 1,000, and the request needs `read:plugins`. Iterating over the result in the Anthropic Python SDK fetches further pages as needed:

```python
client = anthropic.Anthropic()
plugin_id = "plugin_01Hq3vX8kZcN2mB7pR4tY9wL"

for version in client.organization.plugins.versions.list(plugin_id, limit=50):
    print(f"{version.id}: {version.manifest_version}")
```